Cache diagnostics reached general availability in the Anthropic CLI (`ant`) on 2026-09-28, the date of release 1.36.0. The feature appears in two places, on MessageCreateParams and on Message, and in both it goes by the name `diagnostics`. A new thinking type came in the same release, with the value `between_tools`.